`ZoomVideo.getDevices()` in the Zoom Video SDK for Web is an awaited call whose result groups the available hardware into `cameras`, `microphones` and `speakers`. Reading and changing the devices in use happens on the media stream from `client.getMediaStream()`. As the Zoom plugin's reference shows, three getters report the active devices and three switch methods each take a `deviceId`.

```javascript
const devices = await ZoomVideo.getDevices();
console.log('Cameras:', devices.cameras);
console.log('Microphones:', devices.microphones);
console.log('Speakers:', devices.speakers);

const stream = client.getMediaStream();
const activeCamera = stream.getActiveCamera();
const activeMic = stream.getActiveMicrophone();
const activeSpeaker = stream.getActiveSpeaker();

await stream.switchCamera(deviceId);
await stream.switchMicrophone(deviceId);
await stream.switchSpeaker(deviceId);
```